A new hire on a payments team notices that a Friday summary from Claude is no longer useful. He assumes he needs an admin or the person who originally set it up.

With the On-Call Kit (GitHub repository anthropics/oncall-kit), he does not. Routines, the standing scheduled or event-driven jobs pasted into a channel, are managed from that channel. According to `templates/routines.md`, a person can ask "what routines are set up here?", describe an edit, or ask to disable a named routine, as in "disable the {{Friday rollup}}", with the real name in place of the placeholder. Anyone in the channel can do all three, and that is by design. Edits of this kind cover when and where a routine runs. Thresholds and formats are policy, which the kit changes through a pull request to the repo.